**Q: I'm thinking of putting my own `GITHUB_TOKEN` in our Claude Code cloud environment's settings so my release script can use it. Any downside?**

It works, with one exposure to weigh. When you set `GH_TOKEN` or `GITHUB_TOKEN` in a Claude Code cloud environment's settings, the token passes through to the container unchanged, so your scripts and GitHub's `gh` CLI use it directly. The downside is that it's an ordinary environment variable: anyone who uses that environment can read it.

The alternative is to leave both variables unset and let the GitHub proxy authenticate for you by supplying your credentials on outbound GitHub requests. That keeps the credential out of both the environment configuration and the session VM. A script that reads `GITHUB_TOKEN` directly would then get only a placeholder, not a usable token.